An overloaded machine, a damaged project, and less trustworthy results are all ruled out as prices for speed. Inspecting anything the agent did not create before deleting it is required, along with a question to the user when it holds unmentioned content. Normal authorization requests continue, and so does the work when the user asked for that. These limits are written into the slow-command reminder that applications send to Claude Opus 5.6 as a system message after a long-running command.